**Someone on my team keeps saying "shallower thinking fails wherever the margin is thin" about Claude's effort setting. What does that mean in practice?**

The phrase explains why lowering Claude's effort doesn't break one fixed set of eval cases. With less thinking, the failures land on cases where the margin between passing and failing is thin, and which of those cases tip over differs from one run to the next. The failures move. For a cost-reduction search, this means a list of failing cases from one low-effort run won't reliably predict the next run's list. Judge an effort cut by aggregate non-inferiority, meaning the overall score is no worse across multiple runs, and never by per-case reads. Measure it on your own eval.